**Q: We've run chat products for years, and summaries make me nervous because the exact wording of the last few turns often matters. I believe on-demand compaction on the Claude API lets us leave those turns unsummarized. Does it?**

It does. With on-demand compaction, you can keep recent turns word for word after the summary. The summary is a signed compaction block, which the Claude API returns when you send the top-level `compaction` parameter. On later requests, that block goes first, in place of the messages it summarizes, and the recent turns you kept follow it verbatim.

Anthropic announced the feature on September 14, 2026. It is in beta on select models on the Claude API, with the `compact-2026-09-04` header.